Priya maintains a desktop chat application and is adding panels supplied by outside servers. She has started sketching her own message format between panel and app, and has stalled on what happens when a request hangs or fails.

MCP Apps, the UI extension to the Model Context Protocol (MCP), settles this without a new format. SEP-1865 (created 2025-11-21, Final) has the UI iframe and the host, here Priya's application, communicate in both directions over MCP's JSON-RPC base protocol. The design gives two reasons. It reuses existing MCP infrastructure, such as type definitions and SDKs. JSON-RPC also offers advanced capabilities, including timeouts and errors.

Priya can drop her sketch and carry panel messages as standard MCP JSON-RPC, after negotiating the optional extension with the server. The SEP preserves the accepted design; authoritative requirements are in the current specification.